Ravi's team builds desktop extensions for colleagues at a logistics company. He asks developers to post in a chat channel whenever an extension is uploaded and to mention the version number, but half of the uploads go unannounced.

A script that reads the Compliance API's activity feed can replace the chat habit. The `desktop_extension_uploaded` activity records that a desktop extension was uploaded, either globally by an admin or org-scoped by an org owner.

```http
GET /v1/compliance/activities?activity_types[]=desktop_extension_uploaded
```

Each record carries `extension_id`, `version` (the version string taken from the extension's manifest) and an optional `attestations` array, which his script should not assume is present. New versions of an existing org-owned extension have their own type, `desktop_extension_version_uploaded`, which Ravi can add as a second `activity_types[]` value.